A solo data scientist at a startup has written twenty test questions for an analytics agent and wonders whether he needs two hundred. Each one costs him time.

Anthropic's data team gives no fixed count. It says the right number of evals depends on the complexity of the business area and of the underlying data model. Its way to calibrate is to track how well offline accuracy, the pass rate on prepared question/answer pairs, predicts online accuracy, how the agent does with real users. From its own experience, the team reported in its June 3, 2026 article on self-service analytics with Claude that returns diminish past a few dozen evals per topic, with "growth" as an example topic. It added that this ceiling drops with each new model generation.